Working with the context of active projects from inside Claude Code is possible for developers who keep those projects in Linear. Anthropic named this use when it announced, on June 18, 2025, that Claude Code supports remote MCP servers, which expose tools and resources from outside services. The connection is made through the Linear MCP server. According to Linear's Head of Engineering, Tom Moor, the integration puts Linear's projects and issues directly in Claude Code.